Sessions of the Recon Agent, Outtake's autonomous cyber investigator built on Claude, ran a median of 16 minutes as reported in Anthropic's article of July 22, 2026. They routinely stretched to an hour and beyond, since these investigations can require an agent to run autonomously for long periods. The longest run up to that date lasted two hours of agentic work before the agent returned results.